**Q: I recall that Premier Geotech and Testing valued Claude mostly for its integrations. Is that what they said?**

Yes. Kati Jo Hodges, Director of Operations at Premier Geotech and Testing in Baton Rouge, Louisiana, said during the first leg of Anthropic's Claude SMB Tour that "The thing that makes it most beneficial to us are the integrations." Her team uses Slack, and that is how they talk to Claude. It also integrates with Intuit QuickBooks. In her words, "It's pulling everything from everywhere instead of us having to find different pieces of information all over. It's all in one place."